An eval runner built with the claude-api skill records where each input or output artifact of a Claude app's test case is stored. The path starts from the flow root, meaning `.claude/hillclimb/<flow>/`, so an HTML output is recorded as shown here:

```json
{"kind":"html","ref":"baseline/out/case_3.html"}
```

It makes no difference whether `build-report.mjs` (full) or `build-report-lite.mjs` (lite) generates the report. In either case the flow-root-relative path goes in the attachment's `ref` field.